A product manager at a logistics company is puzzled. The developers on his team now finish their code much sooner than they used to, yet customers see new features no earlier than before. He wants to understand where the saved time goes.

This situation is the starting premise of "From Claude Code to an AI-native SDLC", an on-demand webinar from Anthropic about the software development lifecycle (SDLC). Anthropic's framing is that engineers already use Claude Code, "but faster code still waits on review queues, change boards and release windows." All three are places where finished code sits before it ships. From that premise, Anthropic's Applied AI team shares the path it follows with enterprise engineering organizations, from first use of Claude Code to an AI-native process running in their own environment, under their own controls.